For December 10, 2026, the monthly live series aimed at Claude Startups members had one webinar on its list. It came after the November 9, 2026 entry, "Evals for AI Agents: How to Get the Most Out of Every New Model". The December session of Claude Startup Webinars carried the title "Building an AGI-Pilled Company".